**Why an html-plan page starts as a list of level-1 claims**

A reader who loads an html-plan page normally sees just the level-1 claims, the top level of the plan's claim tree, with everything closed. That starting view comes from the default value `0` of the `open` attribute on the `doc-plan` element, and the plugin's blocks reference advises authors to keep it. Other values exist: a number up to `3` sets how far the tree is expanded at the start, while `needs` expands nothing except the paths that lead to decisions.

```html
<doc-plan open="0">…</doc-plan>
```